**Q: Spotted `apim-request-id` on a response from Claude in Microsoft Foundry. What is it, and can I ignore it?**

Keep it. `apim-request-id` is the Azure API Management identifier for your request. Foundry returns it in the HTTP response headers along with `request-id`, and both exist for debugging and tracing.

When you contact support about a Claude call made through Foundry, provide the two values together. The pair helps teams quickly locate the request and investigate it across both Anthropic's systems and Azure's. Look for them in the response headers, since that is where Foundry puts these identifiers; the body follows the standard Claude API response format.